A student assistant is asked to find out where the clinic's setup records the handbook, the location of the deadline tracker and the Slack connection, because the office has just reorganized its files.

The answer lies in the profile of the legal-clinic plugin, from Anthropic's anthropics/claude-for-legal repository, which `/legal-clinic:customize` displays in groups. Seed documents include the clinic handbook, jurisdiction rules, template letters, sample memos and form libraries. Workflow covers case directories, the deadline tracker location and the review queue channel. Integrations covers the status of document storage, Slack and court e-filing, with fallbacks. A fourth group, Outputs, covers the supervisor guide format, client letter templates and memo scaffolds.

The handbook is thus under Seed documents, the tracker under Workflow and Slack under Integrations.